No Anthropic Human Review takes place in a Claude Platform workspace after Enterprise Frontier Safeguards (EFS) is enabled, regardless of whether the workspace existed beforehand. Human Review is the examination of safety monitoring findings by a team at Anthropic. To verify the setup, open the Workspaces page and look at the workspace's side panel. Either **My organization (approved user profiles only)** or **My organization** is the expected value, and the item showing it is **Case review by**.